**Q:** Zoom RTMS content type values? I need the one for transcripts.

**A:** Transcripts use 5, `TEXT`, and chat uses the same value. The enum is `MEDIA_CONTENT_TYPE`, and the Zoom plugin's RTMS data types reference (in the `rtms` skill of anthropics/knowledge-work-plugins) lists six entries:

- 0 `UNDEFINED`: the default
- 1 `RTP`: real-time audio/video
- 2 `RAW_AUDIO`: raw audio data
- 3 `RAW_VIDEO`: raw video data
- 4 `FILE_STREAM`: a file stream
- 5 `TEXT`: text, meaning transcript and chat

This enum is separate from `MEDIA_DATA_TYPE`, where `TRANSCRIPT` has the value 8, so check which of the two a number belongs to.